A property manager has hundreds of lease documents and wants the renewal terms pulled from each. The developer is sketching a script that would farm the leases out to several agents. Claude Managed Agents provides dynamic workflows for jobs that use more than one agent or have many pieces: reviewing hundreds of documents, cross-checking many sources, or repeating the same step across many items.

Enabling them takes two additions to the agent config. The first is this setting:

```yaml
multiagent: {type: "multiagent_20261001", workflows: {type: "enabled"}}
```

The second is a line in the system prompt saying which kinds of tasks call for a workflow run, for example "Use a workflow run when asked to review a large batch of leases." Because every agent in a run uses tokens, the session also needs a budget.